**The server certificate calendar of an MCP tunnel on Docker Compose**

The proxy (`mcp-proxy`) in a Claude Enterprise MCP tunnel stack needs a server certificate from a certificate authority (CA) that the tunnel trusts. When the deployment uses the **Setup token** option or the **Your own CA** option, that certificate lasts 90 days, and a command run every day keeps it current.

```bash
cd /path/to/mcp-tunnel && docker compose run --rm -T setup renew-cert --output=dir:/data --renew-before=720h
```

**On install day**, put in the deployment directory's path and run the command once by hand. A new install logs `server certificate not yet due for renewal; skipping`. Then schedule it daily, for example with cron, under a user with access to Docker, and raise an alert when it fails.

**Also on install day**, with the **Setup token** option, ask an Owner to revoke the token under **Setup tokens** on the tunnel's page as soon as setup passes. Keeping it for later renewals has no purpose, because renewals and the running install work without it. Keeping it does carry a risk: until it is revoked or expires, its holder can add or revoke a CA on the tunnel. Revocation doesn't remove a CA that the token added, so the tunnel's CAs are checked afterward.

**While more than 30 days remain**, the daily run has nothing to renew.

**At 30 days or less**, the threshold that `--renew-before=720h` expresses, the command renews the certificate.

One option is outside this calendar. A deployment that uses **Your own server certificate** has no setup component and no renewal job, so it skips the schedule, and you renew that certificate yourself before it expires.